A car-rental firm emails branch managers whenever access to a plugin changes. Per-plugin changes trigger mail reliably, but when an administrator changed the default for a whole collection, nobody heard about it.

In a Claude Enterprise organization, the Plugins API controls who can use a plugin through installation settings, and the Compliance API Activity Feed reports the two kinds of change differently. Setting or removing one plugin's installation setting emits `plugin_installation_preference_updated`. Changing a marketplace's default installation setting emits one `marketplace_updated` event and no per-plugin events, even though the organization-wide value changes for every plugin inheriting that default.

The mailer needs a second handler. On `marketplace_updated`, it should re-read access for that marketplace's plugins and compare it with its saved copy before sending, since the same event also fires when an administrator or owner starts a synchronization in claude.ai.